Watching raw events for a beekeeping-handbook generator, a developer continues a paused reply and sees the paragraph open again from its first word. She files a bug saying that Claude started over.

This is how Resumable Messages (beta, header `resumption-2026-10-08`) streams a resuming request. It doesn't carry on from the middle of the block. It opens the incomplete block again and sends it from the start, with the output that was already returned marked as replayed:

```sse
event: content_block_start
data: {"type": "content_block_start", "index": 0, "content_block": {"type": "text", "text": ""}}

event: content_block_delta
data: {"type": "content_block_delta", "index": 0, "replayed": true, "delta": {"type": "text_delta", "text": "An ind"}}

event: content_block_delta
data: {"type": "content_block_delta", "index": 0, "replayed": false, "delta": {"type": "text_delta", "text": "ex speeds up"}}
```

New output begins where `replayed` turns `false`. Her parser should treat this as a fresh block and not append it to the fragment from the paused stream.